Anthropic's "Zero Trust for AI Agents" guide includes an agent implementation workflow, which it presents as a defined, repeatable process built on the security architecture the guide describes. The workflow is divided into phases, and each phase addresses specific security controls while mitigating identified threats. Phase 1 is to identify requirements, Phase 2 is to manage supply chain risks, Phase 3 is to define agent boundaries, and Phase 4 is to defend against prompt injection.